At two in the morning, an on-call engineer for a tutoring app finds this line repeated in the logs after a teammate switched the backend to Claude Sonnet 5.5:

```
"thinking.type.enabled" is not supported for this model. Use "thinking.type.adaptive" and "output_config.effort" to control thinking behavior.
```

That text is the message of a 400 error from the Claude Messages API. It appears when `claude-sonnet-5-5` receives the legacy extended thinking configuration, `thinking={"type": "enabled", ...}`, which set a reasoning allowance through `budget_tokens`. Extended thinking is Claude's step-by-step reasoning ahead of its answer.

The message names both parts of the repair. In the Anthropic Python SDK, `thinking.type.adaptive` corresponds to passing `thinking={"type": "adaptive"}`, and `output_config.effort` corresponds to an argument such as `output_config={"effort": "high"}`. The engineer should look for `"enabled"` and `budget_tokens` in the request-building code and replace them with those two arguments.